Hannah leads a small team building a support portal for a software company. In her Zoom Cobrowse design there are two people in each session: the user asking for help and the staff member assisting them. A junior developer asks whether the server can create one login token and hand it to both sides.

It should create two. The Cobrowse SDK JWT authentication guide in the partner-built Zoom plugin, part of Anthropic's knowledge-work-plugins GitHub repository, says: "Generate different tokens for customer and agent roles." In Hannah's portal, the user asking for help has the customer role and the staff member has the agent role.

Her server generates one JWT (the authentication token) for the customer and a different JWT for the agent. Both follow the guide's other rules: they are generated server-side from the SDK key and SDK secret, they are short-lived, and the SDK secret never appears client-side.